Offering agendas for two events from one MCP server, following the fixed-address pattern, means writing two functions with separate addresses. The reason is that a function registered in the MCP Python SDK with `@mcp.resource("agenda://spring-workshop", mime_type="text/markdown")` serves just the spring workshop's agenda. Any additional event would get another function, decorated with `@mcp.resource()` and identified by a different URI (the resource's address).